An administrator of Claude Desktop on third-party (3P) may want Code sessions to upload files to the built-in browser only from certain folders, no matter which permission mode a session runs in. Listing those folders in `allowedWorkspaceFolders` does this. A file that is neither in a listed folder nor in the session's own folder is then turned away by Claude Desktop. The limit covers uploads in local Code sessions, which Claude Desktop 19.39161.0 or later supports.